Before a new commerce agent has real authentication, its memory-personalization flow stays out of the index, and it remains out until a real principal (the authenticated user or merchant) exists. Meanwhile each session is bound at its start to one fixed development principal, a TODO records the principal's future source, and the server's clock supplies the time. A user reaches this state by skipping the identity question when running `/scaffold-commerce-agent`, the scaffolding command in anthropics/commerce-agents.